**What kinds of events should I plan for when integrating Smart Embed for Zoom Contact Center?**

Plan around four groups, going by the Contact Center Web Reference Map in the Zoom plugin from Anthropic's knowledge-work-plugins repository. Under the heading "Smart Embed Event Surface", the map starts with init/config events, naming `zcc-init-config-request` and `zcc-init-config-response`. Next come engagement and channel events, then contact search request/response patterns, and finally resize and interaction events. Only the init/config group has event names spelled out in the map, while the other three are described by category alone. The map's list of primary docs includes Zoom's Smart Embed page at https://developers.zoom.us/docs/contact-center/smart-embed/.